Error handling for faster Claude output should expect two HTTP status codes, `429` and `529`. One of them is returned when a Messages API request with `speed: "fast"` exceeds what fast mode allows at that moment. The cause can be fast mode's rate limits, its ramp limits, or its capacity. Staying under the rate limit does not rule out a `429`, because ramp limits can trigger one after fast mode usage rises sharply.